**Claude sign-in option for connectors: status and setup**

The Claude sign-in option for MCP connectors, which lets people sign up for a developer's application with their Claude account while adding the connector, is currently in beta. It is intended for developers whose connector is remote and has a Verified listing in the Connectors Directory. Setup happens through an OAuth app that the developer creates in the Claude Console.